Asking what is on today or who is free is routine at a hair, nail, lash or barber salon. In the Claude plugin Beauty Salon CRM by MakeBox, one component answers by laying out the day or the week per stylist and locating free times. Booking a visit, moving it or cancelling it happens once approval has been given. These scheduling jobs belong to salon-bookings.